**We're moving our self-hosted Claude Managed Agents gateway from `anthropic-messages` to another format. We've never touched the streaming setting. Will anything change?**

Yes, streaming will switch off. The default of `inference.gateway.streaming` depends on the format:

| `inference.gateway.format` | Streaming default |
| --- | --- |
| `anthropic-messages` | `true` |
| `bedrock-invoke` | `false` |
| `vertex-raw-predict` | `false` |

To keep receiving replies as the model produces them, set `inference.gateway.streaming` (`CMA_INFERENCE__GATEWAY__STREAMING`) to `true` when you change formats. The streamed call then uses a variant of your configured URL: `bedrock-invoke` appends `-with-response-stream`, and `vertex-raw-predict` swaps `:rawPredict` for `:streamRawPredict`. All of this holds only for `inference.provider: gateway`.